**Two pictures of AI at work in the Code with Claude session on Claude Managed Agents and Asana AI Teammates**

The description of a San Francisco Code with Claude session, titled "Building with Claude Managed Agents and Asana AI Teammates," is built on a contrast between how it says organizations use AI now and what it says AI can do.

| | The present, as the description sees it | What the description points toward |
|---|---|---|
| State of the organization | Most AI value is "locked in isolated experiments" | The "Agentic Enterprise" that was promised |
| Role of AI | Support alone is what it rejects as the limit | Helping to "ideate, orchestrate, and complete the work" |

On the first row, the description is direct about the gap. It holds that an organization with most of its AI value confined to isolated experiments has not arrived at the Agentic Enterprise, its term for the outcome "we’ve been promised."

The second row concerns scope. The three verbs run from coming up with ideas, through coordinating the work, to finishing it. The description says AI can help with all three, and adds "Not just support." The word "just" matters: support is not ruled out, but the description argues that AI's contribution can go beyond it.

Both columns are the session description's claims. The session's page on claude.com offers a recording to watch.